**Q: Our repo has about 900 files and changes daily. I believe that's the kind of project for which the claude-automation-recommender skill suggests a code-reviewer subagent. Correct?**

Yes. That skill, from Anthropic's claude-code-setup plugin, intends its code-reviewer template for automated code quality checks on large codebases. It lists three signals for recommending it: more than 500 files, frequent code changes, or a team that wants consistent review. Your repository shows the first two.

A subagent is a specialized Claude instance with its own context window, and this one runs code review in parallel while you continue working. The template sets the model to sonnet, for balanced quality and speed, and grants four tools: Read, Grep, Glob and Bash.